**Q: What is Dust? I saw it listed among Anthropic's customer stories.**

Dust is a software startup based in Europe and a customer of the Claude Platform. Its product is a multiplayer AI platform for human-agent collaboration: a shared workspace in which a company's teams build, deploy and manage AI agents. The agents are model-agnostic, meaning they are not tied to one underlying model, and they are connected to the company's knowledge, tools and workflows. They do more than look things up. A Dust agent reads from a company's stack and also writes back to it, for example by updating the CRM, drafting a report or kicking off a workflow, and this happens without writing code.